Who may call Claude has to be set up again after a cutover from an existing Anthropic organization to Claude Models on Google Cloud (Anthropic managed). Nothing from the earlier access setup transfers: not the API keys, not the workspaces, and not the Claude Console settings. Issuing a fresh batch of keys is not the replacement step. The mechanism to use is IAM roles, granted on the Google Cloud project.